**Q: Production runs on one Claude model, but I'd planned to get my `/claude-api build-eval` baseline from whichever model was handy, on a few cases. Good enough?**

No, on both counts. The baseline number comes from running the entire input set against the model you care about, which here is your production model. The earlier pilot run can be reused as the baseline only if it already covered the whole set; a pilot over a subset means the full set still has to be run.

That number is one of four things a finished eval leaves you with. The other three are an input set you have reviewed, a grading method you have validated, and a runnable script.